Loading commands from two directories in a Claude Code plugin takes an array in the manifest, whereas one directory of agents can be given as a plain string:

```json
"commands": ["./commands", "./admin-commands"],
"agents": "./specialized-agents"
```

Hook and MCP server configuration can be referenced by file, as in `"hooks": "./config/hooks.json"` and `"mcpServers": "./.mcp.json"`. None of these paths is absolute, and each starts with `./`, meaning relative to the plugin root. These are the settings of the "Complete Plugin" sample `plugin.json`, found in the manifest reference of the plugin-dev plugin's plugin-structure skill.